**I keep an SSE stream open only to notice when my Managed Agents agent wants a tool approved. Is there a push alternative?**

Yes. Register an endpoint in the Console and subscribe it to `session.status_idled`. That webhook fires when the agent awaits input: a tool approval, a custom tool result or the next message. It also fires on a pause at the session budget.

With async tools, it might not fire for a call that is waiting on you, so don't make it your only signal there.

In Python, with `event` returned by `client.beta.webhooks.unwrap()` and `notify_user` as your own function:

```python
data = event.data
if data.type == "session.status_idled":
    session = client.beta.sessions.retrieve(data.session_id)
    notify_user(session)
```